# Briefing: The Endpoints of the Beta Deployments API

The Claude API includes a beta Deployments API whose types carry the `BetaManagedAgents` prefix. It has eight endpoints, and they use only two HTTP methods: GET for the two that read, and POST for the other six.

Two endpoints act on the collection path `/v1/deployments`. A POST to that path creates a deployment, while a GET to it lists deployments.

Two more share the path of one deployment, where `{deployment_id}` stands for the identifier of that deployment. A GET retrieves it. Updating it uses POST on the same path, `/v1/deployments/{deployment_id}`.

The remaining four are actions, each a POST to the deployment's path with a suffix: `/archive`, `/run`, `/pause` or `/unpause`. The `/run` endpoint is titled "Run Deployment Now".

| Operation | Method | Path |
|---|---|---|
| Create Deployment | POST | `/v1/deployments` |
| List Deployments | GET | `/v1/deployments` |
| Get Deployment | GET | `/v1/deployments/{deployment_id}` |
| Update Deployment | POST | `/v1/deployments/{deployment_id}` |
| Archive Deployment | POST | `/v1/deployments/{deployment_id}/archive` |
| Run Deployment Now | POST | `/v1/deployments/{deployment_id}/run` |
| Pause Deployment | POST | `/v1/deployments/{deployment_id}/pause` |
| Unpause Deployment | POST | `/v1/deployments/{deployment_id}/unpause` |

Because create and list share one path, and get and update share another, the method alone tells the members of each pair apart. Pausing and unpausing work differently: both use POST, and each has a path of its own.